# Questions about Smart Reports in the compliance activity feed

A Smart Report is an aggregate analysis of an organization's usage over a date range. The Compliance API lists related events at `GET /v1/compliance/activities`.

**What is the attributed rendering?**
It is the rendering that ties usage findings to individual, identified members of the organization. The default rendering identifies no member.

**Which event shows whether that rendering was allowed?**
`claude_insights_attribution_setting_updated` records an organization admin setting the organization-wide control. When the control is off, no member can open the attributed rendering.

**Why does one of these events show the same value twice?**
The feed records every write of the setting. An admin who writes the value that was already in place produces an event whose two values are equal.

**Which event shows that someone saw members identified?**
`claude_insights_report_attribution_viewed` covers three situations. A report was viewed or downloaded in the attributed rendering, one of the sessions it lists was inspected from that rendering, or an organization admin was shown which members one of its recommendations suggests.

**A report vanished from the default list. What should be checked?**
Filter for `claude_insights_report_archived`. Archiving hides a report from the organization's default report list. The person who archived it is either an organization admin or the delegate who ran it, a delegate being a member whom the organization allowed to run reports on a limited scope.

**How are all three types requested together?**

```
GET /v1/compliance/activities
  ?activity_types[]=claude_insights_attribution_setting_updated
  &activity_types[]=claude_insights_report_attribution_viewed
  &activity_types[]=claude_insights_report_archived
```

The request is wrapped for reading. Keep paging until `has_more` is `false`.